**The RRF formula**

The reciprocal rank fusion (RRF) formula gives each document one combined score from several ranked lists of search results. Claude Academy's Building with the Claude API course writes it this way for merging vector and BM25 results:

```
RRF_score(d) = Σ(1 / (k + rank_i(d)))
```

Here `k` is a constant, and `rank_i(d)` is the rank of document `d` in the i-th ranking. The sum has one term for each ranking. A text chunk with a higher RRF score is the more relevant one.